**What effective CLAUDE.md files contain**

CLAUDE.md files, which give Claude Code persistent context about a project, are most effective when they solve real problems, according to Anthropic's guide. The guide names three such jobs: documenting the commands a developer types repeatedly, capturing the architectural context that takes ten minutes to explain, and establishing workflows that prevent rework. It adds that the file should reflect how the team actually develops software, not theoretical best practices that sound good but don't match reality.